**Q: A colleague's subagent results have `fallback_credit` under `usage`, and my project's types don't know it. We pinned the TypeScript Agent SDK at v0.3.228. Which version do I need?**

You need TypeScript Agent SDK v0.3.285 or later, which bundles Claude Code v2.1.285. A pin at v0.3.228 predates the field.

`usage.fallback_credit` sits on the `"completed"` variant of `AgentOutput`, the result type of the `Agent` tool that runs subagents. It is declared as `fallback_credit?: unknown`, so even on a new enough SDK it is optional and your code has to check the value before using it. It is part of `usage`, which Claude Code fills from the subagent's final API request.